**New user here. After the plugin publishes the plant dashboard, can my team see it right away?**

No. A live dashboard from the Claude for Manufacturing plugin, whether the Operations Command Center or the Quality Register, is private until the user shares it, and the user does that in claude.ai. The plugin's `live-dashboard.md` says that no skill shares a dashboard and no skill says that one is shared. It forbids wording such as "shared with the team," "posted," "published to the plant" or "scheduled." For colleagues to see the page, you have to share it yourself.